Age range, health status, laboratory ranges, background medical treatment and a specific diagnosis or set of symptoms are candidate inclusion criteria for a trial. So are appropriate consent and assent, use of appropriate contraception, and a person's willingness and ability to take part in study procedures. The list is not closed, since the design and risk of a study may call for more. These suggestions come from Section 5.1 of the NIH/FDA protocol template in Anthropic's clinical-trial-protocol skill, in anthropics/healthcare.